In the hillclimb state schema (v2), the JSON format that an adapter hands to the hillclimb eval report renderer, a `Turn` is one entry in a transcript. Two fields are required: `role` and `content`. The `role` takes one of five values, and `content` is always a string.

```ts
{
  role: "system" | "user" | "assistant" | "tool_call" | "tool_result",
  content: string,
}
```

User, assistant and system turns carry markdown in `content`. Tool turns carry the pretty-printed arguments or the pretty-printed result instead.